**"Session not found": a workspace mismatch as the cause**

"Session not found" in the Anthropic Console does not necessarily mean that a Claude Managed Agents session is gone. The page also appears when a trace link uses `default` as its workspace while the session lives in another workspace. No workspace-agnostic session route exists in the Console, and no automatic redirect happens. The page does offer a "Search workspaces" button, which locates the session.